**Q: Our plugin already points at our remote MCP server. Submitting the server separately as a connector would just be duplicate work, wouldn't it?**

Submit it anyway. A listing in Claude's Connectors Directory gives your organization the server's details, its authentication configuration and a dashboard. It also lets you pair the connector with the plugin that points at it.

To do it, open the developer portal at claude.ai/directory/manage, select **Submit new**, and choose **MCP connector**. The server has to meet the usual connector requirements, including an `https://` URL and annotated tools. This advice is for remote servers only. A local MCP server can't be submitted on its own and reaches the directory only inside a plugin.